During background compaction, a beta feature of the Claude API, there is a stretch of time when the summary has been requested but not yet returned. The conversation proceeds on its full, uncompacted history throughout that stretch. Each new turn is appended at the end. Messages that are already in the history must not be edited. A second compaction request must not be started until the pending one has either been swapped into the history or has failed, for example by returning a `stop_reason` other than `"compaction"`.